The analyze -> apply -> run loop is the core of hill-climbing a Claude-powered app against a fixed eval: read the failures, change something, and run the eval again. It rests on one assumption, that each failure is caused by the artifact being tuned (the part of the app that is edited each round). That assumption weakens once the easy content gaps are filled. From then on, remaining failures increasingly come from the grader, the harness, the artifact's structure, or plain variance, and another content round cannot move them.